**Content that benefits from prompt caching**

Prompt caching pays off on text that appears across multiple requests to Claude in a session. Three kinds of content commonly repeat in this way:

- system prompts
- conversation history
- large documents being analyzed

With caching in use for Claude on Amazon Bedrock, the initial request writes the work done on this content to a cache, and follow-up requests containing the same text can read it back.